A TLS-inspecting proxy may catch Claude Code's fast mode availability check and send back a block page with HTTP status 200. Claude Code takes that page, or any page an intercepting proxy substitutes for the real reply, as word that fast mode is turned off for the organization. The organization's actual setting may well be enabled, yet the user who runs `/fast` sees "Fast mode has been disabled by your organization".